**How to list Claude Code session activity with the Compliance API**

A Claude Code session is one coding interaction with Claude. To see what happened to sessions in your tenant, filter GET `/v1/compliance/activities` with `activity_types[]`. That parameter cannot be combined with `exclude_activity_types[]`.

**Step 1. Request the lifecycle events.** `ccr_session_created` and `ccr_session_deleted` mark the creation and deletion of a session, and `ccr_session_updated` marks a change to its settings.

```http
GET /v1/compliance/activities?activity_types[]=ccr_session_created&activity_types[]=ccr_session_updated&activity_types[]=ccr_session_deleted
```

**Step 2. Add tag changes.** `ccr_session_tags_updated` means that a value was set or changed for some tag keys, or removed for others. Routines, which the apps also call scheduled tasks, have a separate type for the same kind of change, `ccr_routine_tags_updated`.

**Step 3. Add user contributions, knowing that they are incomplete.** Include `ccr_session_file_added` for files that a user added to a session. Include `ccr_session_feedback_submitted` for feedback sent to Anthropic with part of the transcript or with a model response's ID. Not every added file and not every such report produces an activity, so a missing event does not prove that nothing was added or sent.

**Step 4. Add messages between sessions.** `ccr_cross_session_message_accepted` concerns two sessions that belong to the same user. The sender is a cloud session and the receiver requires a trusted device. Because a cloud session has no device to check, the server verified instead that the sending session also requires a trusted device. You will see that the message was accepted, but its text is not recorded.

**Step 5. Page to the end.** Continue until `has_more` is `false`, even if a page holds fewer than `limit` activities.